An operations analyst is building an inventory of her company's connections to Anthropic. For each link into the private network, she wants an identifier, a creation time and a way to tell whether it has been retired.

Each link is an `anthropic_beta_tunnel` resource in the Anthropic Terraform provider. It represents an MCP tunnel, which lets Anthropic reach MCP servers inside a private network. Besides `domain`, the hostname that Anthropic assigns, the resource has three read-only string attributes that fill her columns.

The `id` attribute is the tunnel's unique identifier and is prefixed with `tnl_`. The `created_at` attribute is an RFC 3339 datetime string indicating when the tunnel was created. The `archived_at` attribute is an RFC 3339 datetime string indicating when the tunnel was archived, and it is null if the tunnel is not archived, which is how she can separate archived tunnels from the rest.